Refetching from `jwks_uri` is the step between a failed key lookup and a rejection in manual verification of Sign in with Claude (beta) ID tokens. The `jwks_uri` value comes from the discovery document. Since the signing keys rotate, an app that finds no key matching the token header's `kid` and `alg` fetches the keys again. It rejects the ID token when the fresh set also has no match.